Amara is a data scientist at an online furniture shop. Yesterday the shop's support agent failed on a delivery question, and she has two things to settle: what caused that failure, and how good the agent's answers are in general.

Both needs map to capabilities of the MLflow Skills plugin, which works from Claude Code and requires MLflow 3.8+. For the single failure, the plugin includes trace analysis and debugging, aimed at finding the root cause of agent failures. Amara can ask, "analyze this trace — why did it fail?"

For the broader picture, the plugin offers structured agent evaluation. It uses scorers, which grade the agent, and these can be either built-in or custom. The prompt "evaluate my agent's response quality" is one way to begin.